**SEP-1330: security considerations**

SEP-1330, titled "Elicitation Enum Schema Improvements and Standards Compliance", is a Standards Track proposal for the Model Context Protocol (MCP). It was created on 2025-08-11 and has reached Final status. Its security review identified no security implications. The stated reason is that the change deals purely with schema structure and standards compliance, namely how enum schemas, the lists of choices used in elicitation, are written. SEP-1330 is preserved as a historical record, so the current MCP specification and its changelog hold the authoritative requirements.